An exec slide stays clean when its backup material sits one click away, so a Claude Cowork prompt for variance slides can request speaker notes with the line "put the supporting detail in the notes pane, not on the slide." To get the same kind of chart that held up in the last board review, name the chart type in the prompt, for example "Use a waterfall on the drivers page."